A ski resort's trail-report app is hosted with a different cloud provider than the Kubernetes cluster that runs its agent. To connect them quickly, a developer suggests exposing the agent server's port to the internet as it is.

That would send a secret across the network unencrypted. The self-hosted Claude Managed Agents server speaks plain HTTP on port 8400, and requests from your applications carry the server API key. Before any client outside the cluster connects, a load balancer or ingress that terminates TLS has to stand in front of the `cma-server` Service, and the app talks to that HTTPS address.

With the load balancer in place, the developer tests it from a machine outside the cluster, using its hostname:

```bash
curl -s https://<host>/cma-server/healthz
```

A working setup responds with `{"status":"ok"}`.